A graduate student in history, Tomasz, wants to ask questions of his archive transcripts with Claude. He installed only `llama-index`, copied a few import lines for the language model and the embedding model, and is unsure which other packages those lines depend on.

The Claude Cookbook notebook "RouterQuery engine" (March 1, 2024), a Python example that routes queries between LlamaIndex query engines using Claude Opus 5.5, installs three packages with pip:

```python
%pip install llama-index
%pip install llama-index-llms-anthropic
%pip install llama-index-embeddings-huggingface
```

The first is LlamaIndex itself. The second, `llama-index-llms-anthropic`, is the Anthropic LLM integration used to reach Claude. The third, `llama-index-embeddings-huggingface`, is the HuggingFace embedding integration, used in the notebook for the model `BAAI/bge-base-en-v1.5`. Tomasz adds the two packages he was missing to match that setup.